"How people are using Claude Cowork" is an Anthropic study of 1.2 million anonymized and aggregated Claude Cowork sessions sampled May 11–31, 2026. It sorted those sessions with a taxonomy, a fixed scheme of 20 categories of work. The taxonomy classified each session by the work being done in it, not by the job title of the person doing that work. The reported percentages are therefore shares of sessions per kind of task, and they do not count users by profession.